**Q: It's only a small Kotlin MCP client on my laptop. Is it fine to paste my Anthropic key into the source code?**

Avoid hardcoding it. A Model Context Protocol (MCP) Kotlin client should keep API keys and other secrets in `local.properties`, environment variables or a secret manager. For the Anthropic key specifically, set `ANTHROPIC_API_KEY` through an environment variable. The Kotlin tutorial client reads it that way and refuses to start when it is missing or blank:

```kotlin
val apiKey = System.getenv("ANTHROPIC_API_KEY")
require(!apiKey.isNullOrBlank()) { "ANTHROPIC_API_KEY environment variable is not set" }
```

For local development, use a `.env` file together with appropriate `.gitignore` rules. This command adds the file to the ignore list:

```bash
echo ".env" >> .gitignore
```